**What does "Auto mode could not evaluate this action and is blocking it for safety" mean?**

When Claude Code shows exactly this text:

```text
Auto mode could not evaluate this action and is blocking it for safety — run with --debug for details
```

the auto mode classifier, the model that reviews actions before they are approved automatically, sent back a response Claude Code couldn't parse. Trying the action again usually works on the next attempt. To see what went wrong, start Claude Code with debugging on and repeat the action, then read the debug log:

```bash
claude --debug
```